**Group mappings and the "Custom" role under SCIM**

Group mappings, when enabled in a Claude Enterprise organization whose provisioning mode is SCIM directory sync, set each member's role from the identity provider (IdP) group-to-role mapping rather than from the Members page. A "Custom" role set before mappings were enabled, or set another way, works until the next full sync and then reverts to the mapped role. The audit log doesn't record the reversion. To keep someone on "Custom," add them to an IdP group mapped to "Custom" in Organization settings > Organization and access, then run a sync.